A first-time user who wants New York City public records in Claude does not need an existing account with the plugin's service before connecting. Signing in with Google, or with an email code, is enough, and a free account is created in the course of that sign-in. This is how access works for the marketplace plugin Akil — New York City.